**Before and after: simplifying a batch-listing loop in Go**

Suppose a script built on the Anthropic Go SDK has one job, which is printing the ID of every message batch. The Claude API delivers such lists in pages, and the SDK gives two styles of access. The original version used the single-page style.

*Before*

```go
page, err := client.Messages.Batches.List(context.TODO(), anthropic.MessageBatchListParams{
	Limit: anthropic.Int(20),
})
for page != nil {
	for _, batch := range page.Data {
		fmt.Println(batch.ID)
	}
	page, err = page.GetNextPage()
}
if err != nil {
	panic(err.Error())
}
```

Here `.List()` retrieves the first page as a standard response object. Two loops are needed: the inner one ranges over `page.Data`, and the outer one advances by reassigning `page` and `err` from `page.GetNextPage()`. The error check sits below the outer loop.

*After*

```go
iter := client.Messages.Batches.ListAutoPaging(context.TODO(), anthropic.MessageBatchListParams{
	Limit: anthropic.Int(20),
})
for iter.Next() {
	fmt.Println(iter.Current().ID)
}
if err := iter.Err(); err != nil {
	panic(err.Error())
}
```

`.ListAutoPaging()` accepts the same `anthropic.MessageBatchListParams` but returns an iterator over the items of all pages. `iter.Next()` moves forward, `iter.Current()` yields the batch, and further pages are fetched automatically as the loop needs them.

One line must survive the rewrite. The auto-paging call has no `err` return value in its assignment, so the failure check moves to `iter.Err()` after the loop.

The first form remains the right one when code cares about page boundaries or wants just one page. For this script, which treats all batches alike, the iterator removes a level of nesting.